Two meetings sit back to back on Lena's calendar. The first is with a logistics firm still deciding whether to buy from her. The second is with an existing customer whose contract comes up in about ten weeks. Both matter, but she needs to walk in thinking about different things.

The briefing guide of the weekly-prep-brief skill, in the partner-built Common Room plugin from Anthropic's knowledge-work-plugins repository, gives both meetings full research depth but points each one in a different direction. An active opportunity, meaning an open deal, gets full research with emphasis on deal signals. A renewal within 90 days gets full research with emphasis on risk and health signals. Ten weeks falls inside the 90-day window, so the guide has Claude stress deal signals for the logistics firm and risk and health signals for the renewing customer.